Before a scheduling change at one clinic, a regional HR manager for a veterinary chain needs the meal-break rule for the staff who work there. A table covering the whole country would bury what he needs. The `wage-hour-qa` skill in the employment-legal plugin of Anthropic's claude-for-legal repository answers for the relevant jurisdiction or jurisdictions only, and gives a 50-state survey only when the user asks for one. For a question about a specific employee, the jurisdiction is where that person works. If none is specified, Claude is told to ask, or to answer for the state with the most employees and note that choice. Where the rule differs elsewhere in the company's footprint, the configured list of places it has employees, the answer adds one line saying so. Should the manager want all fifty states, he has to request it.